**Q: I'm setting up my first Zoom Video SDK project on Windows. Where are the SDK files supposed to go relative to my own code?**

The Windows build errors guide in the Video SDK skill of the partner-built Zoom plugin (GitHub repository anthropics/knowledge-work-plugins) expects the SDK to sit in one `SDK/` folder inside your project. That folder has three subfolders: `bin/` for the DLLs, `h/` for the headers and `lib/` for the libraries. Your own files stay at the project root, namely the `.cpp` source file, the `.vcxproj` Visual Studio project file and `config.json`:

```
YourProject/
├── SDK/
│   ├── bin/
│   ├── h/
│   └── lib/
├── YourProject.cpp
├── YourProject.vcxproj
└── config.json
```

The guide's Visual Studio settings point at the same folders, for example `$(SolutionDir)SDK\h` as an include directory and `$(SolutionDir)SDK\lib` as a library directory.